Minutes after Luis edited a configuration file on the team's Linux host, developers report that Claude no longer starts new work there from Claude Desktop. He had changed the number of minutes to `7.5`.

The file, `/etc/claude-desktop-ssh/settings.json`, sets the time limit for no connection in Claude Desktop SSH remote sessions (Claude Desktop 6.6395.0 or later). It has conditions on its value, its owner and mode, and its file system, and a fraction is an error. When the file fails any condition, remote servers on the host (Claude Desktop's processes there) start no new Claude Code engines until root fixes the file. Until then, each remote server keeps applying the limit that it already read, or only the 30 days if it read none. As root, Luis writes a whole number for `unattendedLimitMinutes` and checks the file's ownership, mode, and location.